Farid works at a think tank and receives long reports every week. For each one he wants the main ideas, the tone and a check of the factual claims, and he wonders whether AI agents could do these jobs at the same time.

His case is one of Anthropic's own examples of a parallel workflow, where multiple agents run independent tasks simultaneously. Its March 5, 2026 article "Common workflow patterns for AI agents—and when to use them" calls document analysis a strong use case: run extraction of key themes, sentiment analysis, and factual verification in parallel, then combine the insights.

Anthropic gives two further examples. In automated evaluations, each agent checks different quality metrics. In code review, multiple agents examine different vulnerability categories. Farid would send each report to three agents and then merge what they return.